**Checklist request: which runner settings will stop `compact_before_next_turn()` from working in the Claude Python SDK?**

Beyond creating the tool runner with the `compact-2026-09-04` beta, look at two settings.

First, `context_management`. The runner drops this field when it builds the on-demand compaction request, so having it set isn't automatically a problem. If it contains a compaction edit, however, the runner can't compact. Choose one kind of compaction per runner.

Second, the task budget. Unlike `context_management`, it's passed along unchanged. If `output_config.task_budget.remaining` is set, the compaction request comes back as a 400 error, so leave it unset. Java and PHP spell that field `outputConfig.taskBudget.remaining`, while C# and Go use `OutputConfig.TaskBudget.Remaining`.